**Q: When Claude Tag reproduces a bug, is it running code on my laptop? Will its files still be around later?**

Nothing runs on your computer. Claude Tag (Claude in Slack, on Team and Enterprise plans) carries out tasks in an ephemeral sandbox, meaning a temporary workspace. That sandbox is created when a conversation starts, and it holds whatever code or files Claude is working with. Once the conversation goes idle, the sandbox is discarded. Don't count on it as storage, then. If you ask Claude to fix a bug, for example, also ask it to open a pull request with the fix.